Rewriting conversation history carries a risk for clients that resend thinking blocks, which hold the reasoning from the model's previous responses. Consider a coding agent on `claude-sonnet-5-6` that rewords its second turn before making its tenth call, while still including the thinking blocks it received. That call can be refused with a 400 error. The reason editing past turns has this effect is documented on Claude Platform under the name preserved thinking, which is reference material for Claude Sonnet 5.6.